An airline crew scheduling tool, written in Java, has a helper class that reads the region from environment variables, then parses the AWS config file, then queries the EC2 instance. A new hire asked to add Claude calls would like to avoid extending it.

The Java SDK for Claude in Amazon Bedrock already covers those places through `BedrockMantleBackend.fromEnv()`. That method relies on the default AWS Region provider chain, which also looks at the AWS config file and EC2 instance metadata. The Java SDK reads the environment only when this method is called.

```java
import com.anthropic.bedrock.backends.BedrockMantleBackend;
import com.anthropic.client.AnthropicClient;
import com.anthropic.client.okhttp.AnthropicOkHttpClient;

AnthropicClient client = AnthropicOkHttpClient.builder()
    .backend(BedrockMantleBackend.fromEnv())
    .build();
```

The client then calls the Messages API on the `bedrock-mantle` endpoint with `client.messages().create(...)`.